A program manager has long wanted a roundup of customer-reported problems, but it keeps falling off her list because reading every channel would swallow her schedule. Her director asks how much effort delegating it might save.

One estimate comes from Steph Soderborg of Anthropic's product strategy and operations team, quoted in Anthropic's August 28, 2026 article on Claude Tag, the product that brings Claude into Slack. She had Claude compile the product problems enterprise customers reported in the previous week. By her estimate, combing through, analyzing, and synthesizing that much information herself would have taken at least a week of full-time work, or would never have gotten done. With Claude Tag she spent a few minutes shaping the request, and Claude worked in the background. The week figure is her own estimate for that task.